**Q: Steps for adding Claude re-ranking to hybrid search?**

There are five, as laid out in the Claude Academy course "Claude with Amazon Bedrock":

1. Run your hybrid search, vector plus BM25, as usual.
2. Merge the results from the two indexes as you did before.
3. Pass the merged results to a re-ranker function.
4. Have the re-ranker send everything to Claude with a specific prompt.
5. Receive from Claude a reordered list of the most relevant documents.

The first two steps are your existing hybrid retrieval, unchanged. Steps three through five are the new part, called LLM-based re-ranking, in which Claude reorders the candidates by relevance to the user's question. Waiting for Claude's response adds latency to each search.